Three credential names appear around Claude Managed Agents self-hosted sandboxes, where a worker you run executes the agent's tools, and each has a recognizable form:

| Name | Form |
|---|---|
| `ANTHROPIC_ENVIRONMENT_KEY` (environment key) | `sk-ant-oat01-...` |
| `ANTHROPIC_WEBHOOK_SIGNING_KEY` (webhook signing key) | `whsec_...` |
| `ANTHROPIC_WORK_SECRET` (work-item `secret`) | per-session value |

The first two are identified by prefix. The third is identified by origin: Anthropic issues it on the work item that a worker has claimed.